**I was under the impression that all the tools in one Agent SDK server had to return results in the same style. One of mine returns pictures, another returns JSON, and a third needs custom error messages. Should I split them up?**

There is no need to split them. The Claude Agent SDK lets you mix its custom tool patterns within one in-process MCP server, the object built by `create_sdk_mcp_server` (Python) or `createSdkMcpServer` (TypeScript).

Each tool's handler uses the pattern it needs. The picture tool puts `image` or `resource` blocks in its content array. The JSON tool sets `structuredContent` on its result to return machine-readable data. The third returns `isError: true` so that you compose the message Claude reads instead of surfacing the raw exception, as in this TypeScript handler return value:

```typescript
return {
  content: [{ type: "text", text: "Unsupported conversion" }],
  isError: true
};
```